An engineer at a large company hears from a friend at a startup that she invites Claude to her video calls without any setup from IT. He looks for the same option and doesn't find it.

The difference may be the plan. For Claude Meetings, Anthropic's beta feature that lets Claude join calls, the defaults run in opposite directions. On Team plans, inviting Claude to meetings is available by default, and an admin can turn it off. On Enterprise plans, an admin turns it on, for all or part of the organization. If his company is on Enterprise, his next step is to ask an admin, who can enable it for everyone or only for part of the company.